**Total beginner. My company bought Claude Platform on AWS and I was told to "log in to the console." The AWS one or an Anthropic one?**

You pass through the first to reach the second. Claude Platform on AWS uses the standard Claude Console at `platform.claude.com`, and access to it is federated through AWS IAM, so sign-in begins on the AWS side:

1. Assume an IAM role that has the `aws-external-anthropic:AssumeConsole` permission.
2. In the AWS Console, open the Claude Platform on AWS page.
3. Pick a Claude Console role, **Admin** or **Developer**, and click **Sign in**.

The AWS Console then issues a JWT (a sign-in token) and redirects your browser to `platform.claude.com`, where the Console is scoped to your Claude Platform on AWS organization.